`GET /v1/files` is the List Files endpoint of the Claude API's beta Files API. A successful call returns an object with two fields. The `data` field is an array of `BetaFileMetadata` objects, each describing one file through values such as its `id`, `filename`, `mime_type` and `size_bytes`. The `next_page` field is an opaque cursor for fetching the following page of results, and it is null when no more results remain.

```bash
curl https://api.anthropic.com/v1/files \
    -H 'anthropic-version: 2026-10-21' \
    -H "Authorization: Bearer $ANTHROPIC_API_KEY"
```